`marketplace_id` is the path parameter of the Update Plugin Marketplace endpoint, `POST /v1/organizations/plugin_marketplaces/{marketplace_id}`, in the Claude API's Plugins API for Claude Enterprise organizations. It is a string that holds the ID of the plugin marketplace whose default installation setting the request sets. Such IDs carry the prefix `marketplace_`, as in `marketplace_01HxQ3v9KpZ2mTn8RwLc4Ys7`.